A software vendor is adding a patient-messaging product, and its admin can't find any HIPAA option in the Claude Console. Months earlier, the company obtained Enterprise Frontier Safeguards (EFS) for this organization and confirmed in the process that the organization doesn't process protected health information (PHI).

That confirmation explains the missing option. Anthropic adds a record when a company makes it to get EFS for an organization. With the record in place, the Claude Console hides the **HIPAA compliance** card, and the organization can't turn on HIPAA readiness by either path: the Console with the standard Business Associate Agreement (BAA), or a negotiated BAA through the account team.

Asking for a custom contract won't unblock this organization. The vendor should use a separate organization for the workloads that process PHI and set up HIPAA readiness there.